Adding prompt caching to an existing Claude API call with the least effort takes one extra parameter. The developer leaves `system` and `messages` as they are, and the API caches the request's last cacheable block. This mode is called automatic caching, and in TypeScript it is requested by putting `cache_control` with the value `{ type: "ephemeral" }` directly in the object passed to `client.messages.create`.

```typescript
const response = await client.messages.create({
  model: "claude-opus-5-6",
  max_tokens: 16000,
  system: handbookText,
  messages: [{ role: "user", content: "What does chapter two cover?" }],
  cache_control: { type: "ephemeral" }, // the added parameter
});
```